The search-strategy skill in Anthropic's enterprise-search plugin tells Claude to extract five kinds of components from a user's query. Keywords are the core terms that must appear in results. Entities are people, projects, teams and tools, and Claude is told to use the memory system for them if one is available. Intent signals are decision words, status words and temporal markers. Constraints cover time ranges, source hints and author filters. Negations are the things to exclude from the search.